**Q: I thought the Instrument Data to Allotrope skill was a Claude Code thing only. Can people who use Claude in the browser get it too?**

They can. The `instrument-data-to-allotrope` skill, which converts raw lab instrument files into Allotrope Simple Model (ASM) JSON or flattened 2D CSVs, comes as a ZIP file that you download, and it works in Claude.ai as well as Claude Code.

Claude.ai offers two routes. On a Team or Enterprise plan, an Organization Owner can upload the ZIP to the organization's skills and plugins. An individual user can also upload the ZIP through skills in Claude. For Claude Code, you unzip the file on your own computer into `~/.claude/skills/instrument-data-to-allotrope/`.